To tell Claude how to carry out a single on-call job, for example how to triage an alert or how to write a handoff, Anthropic's On-Call Kit uses one markdown instruction file per job and calls that file a skill. A team reviews and edits these files the way it handles code. Playbooks, templates and a guided setup come with the kit. Readers of the post on building a CI on-call with Claude, found at claude.com/blog/ai-ci-cd-on-call, will find in this kit the materials behind that post.